A problem statement becomes testable when it is specific, for instance by naming the people affected, the cost to them and the cause. Saying that finance managers at mid-market companies lose four-plus hours weekly to reconciling submissions, because their tools lack integration with their accounting software, does all three. Saying only "People struggle with expense reporting" is an observation. The pair is an illustration, offered in the Idea stage chapter of Anthropic's Founder's Playbook for AI-native startups, of its advice on "getting specific before you get moving."